**Struct shape for `Fallbacks`?**

*Go SDK. Primary is `claude-fable-5-2`, backup is Claude Opus 4.8. A bare slice of models is my guess. Correct?*

Close, but the field takes a union, and the slice sits inside its `OfBetaFallbackArray` variant. Each element is a `BetaFallbackParam` with a `Model`:

```go
resp, err := client.Beta.Messages.New(ctx, anthropic.BetaMessageNewParams{
    Model:     "claude-fable-5-2",
    MaxTokens: 16000,
    Betas:     []anthropic.AnthropicBeta{anthropic.AnthropicBetaServerSideFallback2026_07_01},
    Fallbacks: anthropic.BetaFallbacksParamUnion{
        OfBetaFallbackArray: []anthropic.BetaFallbackParam{{Model: anthropic.ModelClaudeOpus4_8}},
    },
    Messages: []anthropic.BetaMessageParam{ /* ... */ },
})
```

Keep the beta constant in the request, since server-side fallback is a beta feature and the two settings go together. If Claude Fable 5.2 declines on policy grounds, Claude Opus 4.8 re-serves the request within this call. The parameter is documented only for the Claude API and Claude Models on Google Cloud (Anthropic managed).